**Join and Authentication Failures in the Zoom Meeting SDK**

Anthropic's knowledge-work-plugins repository on GitHub contains a partner-built Zoom plugin, a Claude plugin for planning, building and debugging Zoom integrations. Its meeting-sdk skill carries a troubleshooting reference for the Zoom Meeting SDK on all platforms, organized around join failures, authentication, video, audio and issues specific to the web.

Several of the entries concern the signature, which takes the form of a JWT (JSON Web Token). When a join attempt returns "Invalid signature", the reference names a malformed or expired JWT as the possible cause and says to regenerate the signature server-side. The authentication entries separate three related cases. A general auth failure may come from invalid credentials, so the SDK Key and Secret should be checked. An expired token means the JWT is too old, and a fresh signature should be generated. A signature reported as invalid during authentication may have been produced with the wrong secret, which calls for verifying the SDK Secret.

Other join errors have nothing to do with credentials. "Meeting not found" suggests an invalid meeting number, and the remedy is to verify that the meeting exists. "Wrong password" indicates a password mismatch, so the meeting password should be checked. "Meeting locked" means the host has locked the meeting, and the listed step is to contact the host.

One caution applies when reading numeric codes. An error code of 0 often signals success, as in the enum value `SDKERR_SUCCESS = 0`, so the reference advises comparing the number against the SDK's enum values.